**Console or Admin API: setting up Anthropic's side for an AKS workload**

Once Entra Workload Identity is configured on an Azure Kubernetes Service (AKS) cluster, Anthropic still needs an issuer registration, a service account and a federation rule before the pod's Entra token can be exchanged for Claude API access. These can be sent to the Admin API directly. For a guided route, visit `platform.claude.com/keys/workload-identity` in the Claude Console, press **Connect workload**, and choose the tile labeled **Microsoft Entra**, whose wizard builds all three from the values you enter.